**I changed a role and nothing happened**

*I toggled a capability on a custom role in our Claude Enterprise org five minutes ago, and my colleague says she still doesn't see it. Did I do something wrong?*

Possibly not. Role changes may take up to 15 minutes to take effect, and members may need to refresh their browser.

Confirm that the edit was saved, too. The procedure is to go to Organization settings > Roles, click the role, update its name, groups, capabilities, permissions, connectors, or models, and then click "Save role."

Keep the reach of an edit in mind: it affects all members in the groups assigned to that role, so the change isn't limited to your colleague.